**Decision guide: which Claude Code feature covers a need that comes up in a project?**

A Claude project is an ongoing conversation in which Claude runs each task as a thread. Projects are in public beta on Pro, Max, Ultra, Team, and Enterprise plans, and a thread is a cloud session unless you let Claude run it on your computer. Three common needs lead to three different features.

**Do cloud threads lack a variable or a secret?** Configure the cloud environment that the threads use. Environment variables and network secrets are both given to cloud threads there. Set the value once in the environment, try it with one thread, and then send the remaining work as new threads.

**Should the work be automated with a schedule or a trigger?** Use scheduled tasks, the Claude Code feature that covers schedules, triggers, and the management of automated work. Claude can create a scheduled task from a project, and a task created that way falls under the same feature.

**Does the work depend on tools or services that only your machine can reach?** Agent view fits this case. It is the Claude Code feature for managing multiple agents, and it lets you run several sessions on your own machine and keep track of them. A project offers a related option, which is to let Claude run a thread on your computer. The computer you pick needs Claude Code v2.1.302 or later, and the thread loses contact with your folder if the computer goes to sleep or if the desktop app or `claude remote-control` quits.